Three kinds of Slack message signal that something is holding up a user's work: a question they asked that nobody answered, an issue that was raised, and an explicit mention of being stuck. When Claude drafts a standup update with the partner-built Slack plugin from the anthropics/knowledge-work-plugins repository, it is instructed to group such messages together, and the plugin's `standup` command names this group "Blockers".